Word and Excel copies in Claude for Manufacturing are written by a fixed order of tools. Skills are told to use the session's Word or Excel skill where there is one (Cowork has both), and otherwise `python-docx` or `openpyxl` where already installed. Installing a package for the job is forbidden, and so is hand-building the file's XML. When no writer exists, the skill writes no file and says so in one line: "No Word copy this session: no Word writer available." The document is already in the reply.